**Q: I'm new to Kanban. In the Canopy app spec, how would I notice that a column holds too much work, and what can I do to a column?**

The Canopy build plan (`prompts/canopy/BUILD_PLAN.md`, in Anthropic's archived repository anthropics/riv2025-long-horizon-coding-agent-demo) uses an optional WIP limit, meaning a work-in-progress limit. Each column header on the Kanban board shows the column's name and issue count. If a WIP limit is set, the header also shows an indicator that turns red when the limit is exceeded.

Five column actions are specified: add an issue at the top or bottom, click the name to rename the column, set the WIP limit, clear done items (which archives them), and delete the column, which asks for confirmation.